**A cloud session involved a screenshot, but there's no trace of it. Bug?**

*On laptop sessions I at least see a marker where the image was.*

That difference is expected. Remote Compliance API transcripts, for sessions in the cloud, omit non-text blocks entirely. Local transcripts, for sessions on users' machines, replace each image, PDF, or other binary or structured block with a placeholder `text` block such as `[image content not shown]`, with `truncated` set to `true`.

Other clues exist in both kinds. File names appear in tool-call inputs and outputs, and generated artifact content appears inside tool-call inputs. Neither kind returns raw file bytes, so the screenshot itself can't be fetched from a transcript.